A request for a Workspace's members through the Claude API gets pages of 20 items unless it asks for a different size. Any page size from 1 up to 1000 is allowed, so a caller can reduce the number of requests for a large Workspace by asking for bigger pages. On the beta List Workspace Members endpoint, the setting for this is the optional query parameter `limit`.